# Code review: a shell profile change for two Claude Code accounts

**Change under review.** One line is added to `~/.bashrc`:

```bash
alias claude-work='CLAUDE_CONFIG_DIR=~/.claude-work claude'
```

**Author's description.** "This separates my work and personal Claude Code accounts. Both are Claude Console accounts. I also have `ANTHROPIC_API_KEY` set, so I won't need to do anything at first launch."

**Comment 1, on the alias.** The line is correct for Bash, and it would work unchanged in `~/.zshrc` for Zsh. It sets `CLAUDE_CONFIG_DIR`, the environment variable that chooses Claude Code's configuration directory, so `claude-work` runs under the work account while `claude` stays personal. Settings, session history, and the claude.ai login or API key are kept per directory. Open a new terminal after saving, and the first `claude-work` run handles login and setup for the new directory.

**Comment 2, blocking.** How did you sign in to the two Console accounts? A Console login uses your Console credentials and works with or without creating an API key. The difference matters here: if both sign-ins were made without an API key, the two directories won't isolate them, because Claude Code stores that type of sign-in outside the configuration directory. An API key, like a claude.ai login, does belong to its directory.

**Comment 3, on the description.** The claim about first launch overstates things. With `ANTHROPIC_API_KEY` set, Claude Code asks whether to use the key, and it can skip the login prompt when you approve it. Please reword the description to mention that approval step.